`Items`, `HasNext` and `Next` are the members used for manual pagination in the Anthropic C# SDK. The `Items` property holds the results on the current page of a Claude API list. The `HasNext()` method reports whether another page exists, and the awaited `Next()` method fetches it.

```csharp
var page = await client.Messages.Batches.List();
while (true)
{
    foreach (var item in page.Items)
    {
        Console.WriteLine(item);
    }
    if (!page.HasNext())
    {
        break;
    }
    page = await page.Next();
}
```